The data-context-extractor skill in Anthropic's Data Analyst plugin offers tips for writing domain files, the reference documents that describe one area of data. One tip ranks real query examples above abstract descriptions, summed up as "Show don't tell". Another says to keep sample queries runnable by using real table and column names. A further tip says to note nested/struct fields explicitly, because "These trip people up".